**After my Docker Compose change, the proxy log for our Claude Enterprise MCP tunnel shows `mcp-proxy listening`. Am I done checking logs?**

One more log remains. The tunnel client has its own check, which you run from the install's deployment directory:

```bash
docker compose logs tunnel-client
```

Two conditions must both hold. The output shows `relay authenticated`, and it contains no `at capacity` line. If `relay authenticated` is absent, or an `at capacity` line appears, treat it as a tunnel client error and find the cause in the troubleshooting guidance for tunnel client errors. This check follows the proxy check, and it matters because the host takes no new requests until the new tunnel client connects.